**Review notes on an output collector for Claude Managed Agents (TypeScript SDK)**

The change under review is meant to gather the charts that an agent produced in one session. The agent saves them to `/mnt/session/outputs/`, and the Files API is the right tool for retrieving them, since downloading from that directory is one of its two roles (the other is uploading files for use as session resources).

Submitted code:

```ts
const files = await client.beta.files.list({
  betas: ["managed-agents-2026-04-01"],
});
const chart = await client.beta.files.retrieveMetadata(id);
```

**Comment 1: the listing is too wide.** With no filter, List returns every file uploaded to the account. The collector wants only what one session wrote to its outputs directory, and `scope_id` is the filter that narrows the results that way. Over HTTP the request is `GET /v1/files?scope_id=...`.

**Comment 2: keep the beta.** The `betas` array is correct and should stay. The scoped call passes `managed-agents-2026-04-01` alongside `scope_id`.

**Comment 3: the second call fetches the wrong thing.** `retrieveMetadata` supplies metadata, not the chart. The contents come from `download`, which maps to `GET /v1/files/{id}/content`.

**Comment 4: rename the variable.** `download` returns a `Response`, so calling the result `chart` would mislead the next reader.

Revised code, where `scope_id` identifies the session and `id` is the ID of one of its files:

```ts
const files = await client.beta.files.list({
  scope_id,
  betas: ["managed-agents-2026-04-01"],
});
const response = await client.beta.files.download(id);
```